**Q: Does it really matter where I ask Claude something in Claude Tag? I get my answer either way.**

You get an answer either way, but the place decides who else benefits from it. Ask in a public channel and your colleagues can read Claude's reply, which saves them from asking the same thing again. Ask in a direct message (DM) and the reply stays with you.

The same split applies to corrections. One that Claude saves in a public channel improves its later replies for everyone in that channel, while one saved in a DM stays with you. For that reason, Claude Tag users should pick the public channel when both places would do.